**Where to find the schemas that ASM output is checked against**

Someone who converts laboratory instrument data to JSON and wants to check it against the official definitions needs to know where those definitions are kept. According to the schema overview in the instrument-data-to-allotrope skill, part of the bio-research plugin in Anthropic's anthropics/knowledge-work-plugins repository, they sit on GitLab in the `json-schemas/adm` directory: https://gitlab.com/allotrope-public/asm/-/tree/main/json-schemas/adm. These are the official schemas of the Allotrope Simple Model, abbreviated ASM, the standard for instrument data that the skill targets.